The `allowed_hosts` and `path_prefixes` lists of a Claude Tag Bundle credential each have format rules. A host entry can't be an IP address, a name without a dot, or a host that carries a scheme or a port. A path prefix has to start with `/` and can't consist of `/` alone. The Claude Tag API (beta, available to Claude Enterprise organizations only) refuses entries that break these rules, and a request to add a credential stores nothing if any field is refused.